Priya, a second-year biology student, has worked through the lessons of "AI Fluency for students" on Claude Academy. She has one evening left before lab reports take over her week, and she wants to know what stands between her and the finish. She pictures a long written exam or a project to hand in.

The last step is smaller than she fears. "AI Fluency for students" closes with a final course quiz made up of 8 questions. After her last lesson, Priya goes to that quiz and answers the eight questions, which look back at topics such as the 4D Framework and using AI as a learning partner. A result of 80% or higher passes the quiz, and passing adds the completion badge to her account.